**`CLAUDE_BASH_MAINTAIN_PROJECT_WORKING_DIR` and PowerShell**

`CLAUDE_BASH_MAINTAIN_PROJECT_WORKING_DIR=1` makes Claude Code reset to the project directory after each command in the PowerShell tool, a preview feature that runs PowerShell commands natively. Without the variable, the reset is conditional: it happens when a foreground PowerShell command in the main session finishes outside the working directories. Despite `BASH` in its name, the variable applies to these PowerShell commands.